**Core fields of a federation rule object**

A federation rule object, as it appears in the example 200 response of the Claude API's beta List Federation Rules endpoint (`GET /v1/organizations/federation_rules`), has `type` set to `"federation_rule"` and an `id` that starts with `fdrl_`. An excerpt:

```json
{
  "id": "fdrl_01SDCCSbTxrXDpWc1phhtcfK",
  "name": "prod-deploy-pipeline",
  "type": "federation_rule"
}
```

Besides `name`, the object includes `description`, `attributes`, `issuer_id`, `issuer_name`, `match`, `target`, `oauth_scope` and `token_lifetime_seconds`.